`Ctrl+V` pastes a copied image into the Claude Code CLI, and `Alt+V` is the paste shortcut available on Windows and WSL. Pasting is one of three ways to add an image to a conversation. The other two are dragging and dropping the image into the Claude Code window, and giving Claude the file's path in a prompt:

```text
Analyze this image: /path/to/your/image.png
```